**Q: I remember that `Bash` approvals time out after 10 minutes if Claude Desktop is disconnected from the SSH host. Still true?**

Only before Claude Desktop 6.6395.0. From that version on, a call to a tool that `builtinToolPolicy` sets to `ask` by its bare name, such as `Bash`, waits up to a week while the app is disconnected from the SSH remote session, and then fails.

On a Linux or macOS host, you get the approval prompt when Claude Desktop reconnects after device sleep or a dropped SSH link. Quitting is different: if you quit and reopen the app during the wait, the call is refused. Leave Claude Desktop open if you want the chance to approve it.